Domain knowledge on vol surface interpretation and Greeks analysis is kept, in the LSEG Financial Analytics Plugin, in the option-vol-analysis skill. The command that points to this skill accepts an underlying such as `.SPX` or `EURUSD`, then optionally a strike and an expiry, following this hint:

```
<underlying e.g. .SPX or EURUSD> [strike] [expiry]
```

That command is `/analyze-option-vol`, the plugin's workflow for analyzing option volatility on a single underlying.